The MCP Tasks and Events Working Group sets a minimum for reference implementations in its success criteria: they must exist in at least two Tier-1 SDKs of the Model Context Protocol (MCP). The group's scope describes reference implementations as SDK components demonstrating server-initiated notifications and client-side callback handling. An implementation in a single Tier-1 SDK falls short of this criterion.